`processed_at` on a Claude Managed Agents (beta) event determines how the TypeScript reference custom tool loop treats it. A `user.tool_confirmation` (an allow or deny answer to a paused call) that lacks the field is only queued, and the server can still drop it, so the loop skips it. The first processed confirmation for a `tool_use_id` becomes the decision. Duplicates are filtered by event `id`, which joins the `seen` set only when `processed_at` is present.

```typescript
// Inside the event handler
if (!("id" in event) || seen.has(event.id)) return;
if (event.processed_at) {
  seen.add(event.id);
} else if (event.type === "user.tool_confirmation") {
  return;
}
if (event.type === "user.tool_confirmation" && !states.has(event.tool_use_id)) {
  states.set(event.tool_use_id, event.result);
}
```